**I already have an agent and an environment in Claude Managed Agents. What's the Python code to kick off work toward an outcome?**

This pattern takes two calls: create a session, then send it a `user.define_outcome` event describing the end result and the rubric to grade it by. Outcomes are in beta under the header `managed-agents-2026-04-01`. Here `client` is an `Anthropic()` client, `agent` and `environment` were created separately, and `RUBRIC` is a markdown string of criteria:

```python
session = client.beta.sessions.create(
    agent=agent.id,
    environment_id=environment.id,
    title="Financial analysis on Costco",
)

client.beta.sessions.events.send(
    session_id=session.id,
    events=[
        {
            "type": "user.define_outcome",
            "description": "Build a DCF model for Costco in .xlsx",
            "rubric": {"type": "text", "content": RUBRIC},
            "max_iterations": 5,
        }
    ],
)
```

Note the parameter names on create: `agent` takes the agent ID, and `environment_id` takes the environment ID.